# How to page through all service accounts with the Claude API

An organization with many service accounts needs several calls to `GET /v1/organizations/service_accounts` to see them all. You need an OAuth access token with the `org:admin` scope, since Admin API keys are not accepted here. The examples keep it in a shell variable called `ORG_ADMIN_TOKEN`.

**1. Pick a page size.** The optional `limit` query parameter sets how many results come back per page. It accepts values from 1 to 100, and leaving it out gives you 20.

**2. Request the first page without a cursor.**

```bash
curl "https://api.anthropic.com/v1/organizations/service_accounts?limit=100" \
    -H 'anthropic-version: 2026-10-21' \
    -H "Authorization: Bearer $ORG_ADMIN_TOKEN"
```

**3. Read both response fields.** The accounts are in `data`, an array of ServiceAccount objects. Next to it is `next_page`, which holds either a string or null.

**4. Send the cursor back as `page`.** The response field is named `next_page`, while the query parameter that receives it is named `page`. The cursor is opaque, meaning you pass it along unchanged and do not parse it or build your own.

```bash
curl -G https://api.anthropic.com/v1/organizations/service_accounts \
    --data-urlencode "limit=100" \
    --data-urlencode "page=$NEXT_PAGE" \
    -H 'anthropic-version: 2026-10-21' \
    -H "Authorization: Bearer $ORG_ADMIN_TOKEN"
```

**5. Stop at null.** A null `next_page` means there are no more results.

Because the list runs from newest to oldest by creation time, recently created accounts show up on the first page and the oldest ones on the last. To find the organization's earliest service account, follow the cursor to the end.